A translator working in a web-based editor wants her automation to grab a whole paragraph at once so that it can be replaced, rather than dragging across it character by character. The automation uses the Claude Messages API browser toolset.

The `triple_click` action fits. Its input, `BrowserTripleClickInput`, performs a triple left-click, which typically selects a line or paragraph. The word "typically" matters: selection is the usual result, not a guarantee.

The click can be aimed in two ways. One is a viewport coordinate, a point in pixels from the left and top edges of the visible area. The other is an element reference such as "ref_7", returned by a prior `read_page` or `find` result. References belong to the tab that produced them and become stale after navigation or a major re-render. The block carries `name: "triple_click"` and `toolset_name: "browser"`.